The gap inventory prompt in Anthropic's Claude Code Migration Kit has Claude store the inventory, the table of per-site translation decisions, at a fixed, committed path. Claude then queues a rule for the migration rulebook that delegates those decisions to the inventory by that path. The reason given is that the rulebook is how every implementer finds out the inventory exists. Applying the rule is left to the human, who does so with the first amendment batch; the prompt tells Claude never to apply it.